**Review of each government request at Anthropic**

Anthropic's policy on governmental requests for user information includes an evaluation step. Each request that a government submits is evaluated, and the purpose of that evaluation is to ensure the request is legally valid. The step applies to every request rather than to a selection of them, and Anthropic may also reject a request that it finds overly broad or vague.